Two different errors keep turning up in an airline's operations script, which fetches plugin records from IDs kept in a shared spreadsheet. The developer has been handling both as "missing." The Claude Enterprise Plugins API separates the two cases for a `plugin_id`, for example in `GET /v1/organizations/plugins/{plugin_id}`. A value without the `plugin_` prefix returns `400`. That happens when a row holds a version ID (`pluginver_...`), a marketplace ID (`marketplace_...`), or a plugin's name. A value that does carry the `plugin_` prefix but is not in the organization's inventory returns `404`. The script can report a `400` as a badly formed spreadsheet entry and a `404` as a plugin the organization's inventory does not contain. The lookup takes an Enterprise Admin API key with the `read:plugins` scope.